**Making an AI policy easier for each team to act on**

Not every employee of a nonprofit needs the same depth from its AI policy. Program staff can work from a single page about protecting beneficiary data, while the development team can use guidelines on donor communications and prospect research. Shorter documents like these help people act on the policy, and a user gets them by asking Claude for role-specific policy summaries of the full draft.